Cox Automotive, Thomson Reuters and NBIM are among the industry leaders that Anthropic says it worked alongside when developing a method for driving AI transformation across enterprises at scale. The result, in Anthropic's words, is "a proven three-step approach." That account of the method's origin comes from the foreword of Anthropic's Enterprise AI Transformation Guide.